**Telling a tool request from a text answer**

Whether a Claude API response is waiting on tools can be read from its stop reason. In a regular tool calling run with `claude-sonnet-4-6`, shown in the Claude Cookbook's Python tutorial on Programmatic Tool Calling (November 24, 2025), the text-only expense analysis ended with the value `end_turn`. The step before it, where the model asked for the mock tool `get_custom_budget` to check employees' travel budgets, ended differently. A response that asks for tools to be run, like that one, carries the stop reason `tool_use`.